Priya runs observability for a logistics company, and her organization's Claude spans already flow to an OpenTelemetry collector. A few settings have gone stale, and her plan is to throw the whole setup away and build a new one.

She can edit it in place. In the Claude API, that setup is a telemetry destination, and the beta endpoint Update a Telemetry Destination modifies an existing one. It changes the destination's settings, its state (whether it receives deliveries), or which workspaces it covers. The call is `POST /v1/organizations/telemetry_destinations/{destination_id}`, where the path parameter `destination_id` is the destination's ID in the form `tdst_...`. The body must contain at least one field.

```bash
curl https://api.anthropic.com/v1/organizations/telemetry_destinations/$DESTINATION_ID \
    -H 'Content-Type: application/json' \
    -H 'anthropic-version: 2026-10-21' \
    -H "Authorization: Bearer $ANTHROPIC_API_KEY" \
    -d '{"display_name": "Logistics collector"}'
```